# Code review: a Claude apps gateway setup for AWS

A teammate adapted Anthropic's AWS example for Claude apps gateway (a working example, not a supported production deployment) and submitted part of `gateway.yaml` plus a setup command to be run on a shared host.

```yaml
listen:
  host: 0.0.0.0
  port: 8080
  public_url: https://claude-gateway.internal.example.com
  trusted_proxies: [<your-corporate-cidr>]

session:
  jwt_secret: ${GATEWAY_JWT_SECRET}
  ttl_hours: 8
```

```bash
aws secretsmanager create-secret --name gateway-oidc-client-secret \
  --secret-string '<your-okta-client-secret>'
```

**`trusted_proxies` is wrong.** The list names the front end whose `X-Forwarded-For` header the gateway believes. On ECS and EKS alike that front end is an internal Application Load Balancer (ALB), whose nodes take addresses from its subnets, so write `trusted_proxies: [<your-alb-subnet-cidrs>]`. Every host in those subnets becomes a trusted proxy. Keep the corporate ingress CIDR from overlapping them, and keep out untrusted workloads that could spoof client IPs.

**The rest of `listen` matches the example.** The complete file also needs `oidc`, `store` and `upstreams`, for five top-level blocks.

**`ttl_hours: 8` is the example's session lifetime.** If you want tighter revocation, lower it toward 1.

**The secret is exposed while the command runs.** A literal `--secret-string` argument shows up in the process table and in audit/EDR logs. On a shared or monitored host, write the value to a `0600` file and pass `--secret-string file://<path>`.

**Two secrets are missing.** The example also creates `gateway-jwt-secret`, generated by `openssl rand -base64 32`, and `gateway-postgres-url`. Record each ARN, because the ECS task definition references secrets by ARN.